**Cutting off the worker's token from Python**

A market-research firm has just killed the sandbox of a compromised session on self-hosted Claude Managed Agents. The administrator wants to be sure that the token the worker held for that session is finished too.

That requires force-stopping the work item, the session's entry in the environment's queue, which ends the worker's token for the session. An administrator makes the call, which lives in the Python SDK's `beta` namespace and takes the IDs of the session and its environment:

```python
client = Anthropic()

work = client.beta.environments.work.stop(
    "sesn_local_011CZkZAtmR3yMPDzynEDxu7",
    environment_id="env_local_01595EKxaaTTGwwY3kyXdtbs",
    force=True,
)
print(work.state)
```

The printed state should be `stopped`. A session that has been deleted gets a `404` error. This step follows stopping the sandbox and precedes revoking and replacing the credentials that the sandbox could read.